**Our team routes Claude Code through our own application inference profile on Amazon Bedrock. Does the 1M context window apply when the model is just an ARN?**

It does when you map the model to the ARN. In Claude Code on Amazon Bedrock, an application inference profile ARN gets the 1M token context window when a `modelOverrides` entry maps its model to that ARN. `modelOverrides` is the setting for routing model versions through your own inference profiles, so add an entry for the model behind your profile.

For reference, the models that run with the 1M window by default on the Bedrock Invoke API are the Fable models, Sonnet 5 and later, Opus 4.7 and later, and Haiku 5.5.